**I'm building my first Cowork plugin and want skills, agents, hooks, the works. Is more better?**

No. The create-cowork-plugin skill, part of the cowork-plugin-management plugin in Anthropic's knowledge-work-plugins GitHub repository, advises starting small with the minimum viable set of components. Its reasoning is that "A plugin with one well-crafted skill is more useful than one with five half-baked components." A plugin here is a self-contained directory that extends Claude with skills, agents, hooks and MCP server integrations, and it doesn't need all four. The same skill describes agents as uncommon and hooks as rare, and it says to create directories only for the components that a plugin actually uses.